Missing tool calls, or a streamed tool block that never closes, can result from a Claude API response that ended early. With tools marked `strict: true`, a call that fails to match its schema at an early stop is dropped together with every call after it. For this reason, tools should be executed only after confirming that `stop_reason` is `tool_use`.